**Do I need to make my GitHub repo public to use it as a Claude plugin marketplace?**

You can keep it private. A marketplace is a Git repository that contains plugins, and Claude accepts a private GitHub repository once two things are in place. After you choose **Add > Add marketplace** on the plugins page (claude.ai/customize/plugins) and enter the repository:

1. Connect your GitHub account when the dialog asks.
2. Give the Claude GitHub App access to that repository.

If access is missing, the dialog tells you and shows **Connect GitHub** or **Install the Claude GitHub App**. Plugins from a marketplace you add aren't covered by Anthropic's directory checks, so add only repositories you trust.